**The nightly job with an old credential**

Last month a translation agency moved its Claude traffic to a workspace that writes encrypted prompts and responses to the agency's own bucket. One nightly glossary job was forgotten and still sends the credential it was given a year ago. Its developer assumed that calling Claude Fable 5.2, like the migrated services, would be enough.

The model name doesn't select the workspace. On Claude Platform, a request's workspace is determined by the Developer API key or the workspace ID sent with it. Enterprise Frontier Safeguards (EFS), the beta Zero Data Retention offering for eligible organizations, takes effect workspace by workspace, so that key or ID also settles whether EFS applies.

To bring the job under EFS, the developer has it send the EFS workspace's Developer API key or workspace ID. Its Messages API requests are then covered, whichever model they call.